**Many contracts, many agents, one spending limit**

*A product engineer asks:* We have hundreds of vendor contracts to summarize and cross-check. Is there something on Claude Platform where a group of agents divides that up? And if there is, does the group cost the same as a single agent?

*Answer:* Look at dynamic workflows, a feature of Claude Managed Agents (which is in beta). They are meant for work that fans out or calls for a team of agents: many agents take on the job's pieces and move through them in phases. Don't plan as though you had one agent, because every agent in the run uses tokens. For that reason a session that uses dynamic workflows needs a budget. The budget's amount is given in cents, so "500" means $5.